Working at practice level only, with no client matter attached, is recorded in Anthropic's corporate-legal plugin (claude-for-legal repository) by a specific value on one line of the practice-level CLAUDE.md:

```
Active matter: none — practice-level context only
```

That line determines which matter workspace is active, so this value means that none is. A user who wants this state runs the matter-workspace skill's `none` subcommand, `/corporate-legal:matter-workspace none`, which writes the value and asks the user to confirm.